**Will the second model know what the first one decided?**

Daniel, a computer science student building a course project, spent a while designing a database layout with Opus in Claude Code. He wants to do the implementation with the cheaper Sonnet model, so he starts copying the design into a text file, assuming he will have to explain everything again.

He can skip the copying. Changing models in Claude Code does not clear the conversation. When a session moves from Opus for planning to Sonnet for execution, Sonnet still sees everything Opus produced. Daniel runs:

```text
/model
```

He picks Sonnet from the models available to his account and tells it to carry out the plan. For later projects, `/model opusplan` uses Opus while planning and Sonnet for execution. Exact model names and versions change over time, and `/model` shows the current ones for his account.